**What limits how much Claude Duet can charge once I've approved a purchase through Link?**

The card it pays with is capped at the amount you approved. After you approve an amount in the Link mobile app or at app.link.com, Claude Duet pays with a one-time card limited to that amount. Two restrictions therefore apply to the card: it is one-time, and its limit equals the approved sum. Link is Stripe's digital wallet, and paying with it in Claude Duet was announced as a beta feature in the Claude changelog on October 21, 2026. Approval comes first in the sequence: Claude Duet finds the item, asks you to approve the purchase, and pays once the amount is approved.